New hires at a mobile-app agency learn fastest from real examples, so a mentor wants to replay how senior engineers worked through problems with Claude Code on their laptops, including the reasoning behind each step.

Compliance API session transcripts, available for Claude Enterprise, cover most of that replay. Local transcripts (sessions on users' machines) and remote transcripts (sessions in the cloud) both carry user prompts as `text` blocks, assistant responses as text output only, and tool calls with their results. Thinking blocks are never included in either kind, so the reasoning will be absent from the replay.

The mentor should also read a local transcript as a record of what Claude was asked to do and what it returned. It does not show what occurred on the device itself.